Letting defenders benefit from Claude Mythos 5 while keeping the model out of reach of potential misusers is what Anthropic says one product design achieves. The scan covers code the customer owns. What the customer gets back is a set of detailed findings, not raw model output, and the model stays unexposed. Anthropic gave this explanation in August 2026 for Claude Security, its codebase vulnerability scanner.